Claude Tag read-only mode is a setting that applies at the organization level and restricts the changes people can make by hand to Claude Tag in claude.ai and in Slack. Its job is to help Claude keep behaving the way your pipeline configured it. Here, "pipeline" means the scripts or Terraform configuration that call the Claude Tag API. That API is in beta and is available only to Claude Enterprise organizations.